"Percent of calls used" reads as undefined in the back office of a comic-book shop, where a Python tool on the OpenAI SDK drafts grading notes with `claude-sonnet-5-6`. The formula divides remaining requests by a ceiling that it looks up under OpenAI's header name.

Calls made this way pass through the Claude API's OpenAI SDK compatibility layer, which is meant mainly for evaluating Claude models. It never sends `x-ratelimit-limit-requests`. The request ceiling is in `x-ratelimit-requests` instead. The other two request-count headers keep their OpenAI names and are fully supported: `x-ratelimit-remaining-requests` and `x-ratelimit-reset-requests`. Only one lookup changes, as in this helper, which takes the response headers as a mapping:

```python
def request_budget(headers):
    return (
        headers["x-ratelimit-requests"],
        headers["x-ratelimit-remaining-requests"],
        headers["x-ratelimit-reset-requests"],
    )
```

The limits themselves follow Anthropic's standard limits for the `/v1/messages` endpoint.